**Confirming that a bucket repair worked**

A repair to a customer-owned storage bucket usually doesn't show up until Anthropic's next check passes, and the recovery webhook, `external_storage.recovered` (Claude API organization webhooks, beta), may never come. Confirm the result yourself by fetching the bucket from the Admin API with the `anthropic-beta: efs-2026-10-01` header. A bucket still reported with `status.healthy` as `false` needs the fix repeated. The right moment to fetch is roughly one day after `status.last_checked_at`.